**Decision Guide: Does the ORTEX Plugin for Claude Fit the Job?**

*Does the work involve interpreting short-selling activity?* The ORTEX plugin includes a skill called `ortex-short-analysis`, a methodology for reading short interest (how heavily a stock is shorted), short-squeeze risk, cost-to-borrow and securities-lending signals from ORTEX data. It is meant for moments such as a user asking how heavily a stock is shorted. The marketplace listing states that a bundled analyst skill shows Claude how to read short-selling signals together.

*Is broader market data needed?* The plugin also carries prices, fundamentals, options data, and stock scores and peers. Earnings and macro calendars are included, as are ETF data and US Congress trades. A project that depends on any of these datasets falls within the plugin's stated coverage, even when short selling is not its main subject.

*Must the tool execute orders?* If so, this plugin does not fit. Its listing describes it as read-only and says that ORTEX never places trades.

*Does it matter who built the plugin?* The Claude marketplace shows a developer tier for the ORTEX plugin, and that tier is Verified. Verified plugins come from developers whose identity Anthropic has verified, so the label is a statement about the developer's identity.